**Q: I turned on the tasks extension in my MCP client, and now `tools/call` sometimes gives me the tool output and sometimes a totally different object. Is the server buggy?**

That is expected behavior. Under the MCP Tasks extension, results of supported requests are polymorphic, meaning that one request can return either of two shapes. A request such as `tools/call` may come back with the standard result, or with a `CreateTaskResult`, the handle for work that is long-running. The server makes that choice per request.

Your client has to be ready for both. Check for `resultType: "task"`, which identifies a `CreateTaskResult`. If it's there, take the `taskId` and poll with `tasks/get` until the task finishes. Otherwise, process the response as the ordinary result.